Oluwaseun maintains an open-source Model Context Protocol (MCP) tool and has an idea for changing the protocol itself. He has drafted it in a shared document, but he does not know where a proposal should live, what number to put on it, or how anyone would see its progress.

Such proposals are SEPs, the numbered items such as SEP-2577 that are cited alongside MCP specification changes. Revision 2026-07-28 formalized a workflow for them based on pull requests (PRs), under SEP-1850.

The workflow answers his questions. A SEP is a markdown file in the `seps/` directory, so he converts his draft to markdown and submits it in a PR. Its number is derived from the PR, so he does not choose one. Status is managed through PR labels, which show where the proposal stands. The workflow also formalized sponsor responsibilities.